**Steps a Claude Tag automation plan can't script**

Connecting a new Slack workspace or Enterprise Grid, or disconnecting one, can't be done through the beta Claude Tag API that Claude Enterprise organizations use. The same holds for removing a Claude Tag Bundle, adjusting Claude Tag spend limits, and editing the organization's Slack defaults on the **Slack** page of Claude Tag settings. The API also reaches only six settings, so changing any other Claude Tag setting falls outside it. These tasks, among others, are carried out in claude.ai.